A landscaping company's backend developer must compare the address in a config file with the real one for Claude's link to the crew-routing app. Searching the cluster turns up only the value already suspected of being wrong, so the question becomes who can look up the true one, and where.

Each MCP tunnel in Claude Enterprise has a page in claude.ai, reached from **Organization settings > Tunnels** at https://claude.ai/admin-settings/tunnels. An Owner opens it, meaning someone with either the Owner or the Primary Owner role.

When correcting a wrong domain or ID, the developer should line that person up early. The Owner reads the right values on the correct tunnel's page, provides a connect token or setup token when one is needed, and checks which certificate authorities are listed there and whether they are revoked.